**Briefing for a security lead: what SIEM alerts on Security posture can tell you**

Anthropic publishes sample detection rules that raise alerts when your organization's Security posture on Claude Platform changes. They work on activities recorded by the Compliance API Activity Feed. Two things must be in place: the Compliance API has to be enabled, and your security information and event management (SIEM) system has to be storing those activities.

All five sample attestation rules read one activity type, `org_security_control_attestation_updated`. Between them they use the fields `status`, `action`, `actor.type`, `actor.user_id`, `organization_uuid`, `id` and `created_at`.

Three of the five produce review work for whoever owns a control.

**Second look at an accepted risk.** Someone accepted the risk of not meeting a security control, and another person should review that decision.

```
type == "org_security_control_attestation_updated"
AND status == "accepted_risk"
AND actor.type != "system_actor"
```

**Follow-up on a Failed control.** Swapping the middle line for `status == "control_failed"` yields the rule for a control that someone attested as Failed. Nothing else in the query changes.

**Review after an automatic ending.** Each match here is a prompt to look again at the control named in the activity. Expect that a `lapsed` activity can come late.

```
type == "org_security_control_attestation_updated"
AND action == "lapsed"
```

The remaining two rules watch people. One fires when someone outside an allowlist changes an attestation, and the other fires when one person makes an unusual number of changes in a short time.

These queries are written in no particular query language, so your team will translate them. If the SIEM keeps the activities as Open Cybersecurity Schema Framework (OCSF) events, Anthropic also documents how their fields map to OCSF.